**Q: One check in my Agent Skill evals fails every run, skill or no skill. What now?**

Investigate it before you run another round. In Agent Skill evals, an assertion is a verifiable statement about the output, graded PASS or FAIL on runs with the skill and runs without it. When one always fails in both configurations, there are three candidate causes:

- The assertion is broken, because it asks for something the model can't do.
- The test case is too hard.
- The assertion is checking for the wrong thing.

Work out which one applies and fix it ahead of the next iteration, meaning the next full pass through the eval loop.